An automation specialist at an insurance office is setting up a desktop workflow that moves through an old claims program. While debugging, he wants a way to learn exactly where the mouse pointer sits at a given moment.

The computer toolset in the Claude Messages API has an action for this named `cursor_position`. It gets the current (x, y) pixel coordinate of the cursor. Its input type is `ComputerCursorPositionInput`, and a tool call for it carries `name: "cursor_position"` together with `toolset_name: "computer"`.

The position matters because another action can depend on it. The computer toolset's `double_click` action clicks at the current cursor position when its `coordinate` field is omitted, so `cursor_position` reports the spot where such a click would land.